`id` and `label` both name a `Metric`, a grading criterion in a hillclimb/v2 `state.json`. The `id` is required and serves as the key in `scores{}`. The `label` is optional, and the metric is displayed under its `id` when no label exists. Labels should have at most 14 characters, since the report legend has limited width and cuts longer text off with an ellipsis.

```json
{ "id": "instruction_following", "label": "Follows instr", "kind": "binary" }
```